**Passing one server's results into another**

Kwame built a marketing agent whose scripts read documents from one Model Context Protocol (MCP) server and post content through a second. He reviews tool inputs when the model calls tools directly, but for scripts he only shortens the printed output, assuming that this stops data from leaking.

It does not. In MCP programmatic tool calling (code mode), model-written code runs in a sandbox, and data flows between servers through the host broker without entering the model's context. Tool results from one server are untrusted input to another. Output truncation alone does not prevent exfiltration, since it acts on what the sandbox returns to the model rather than on the calls sent to servers.

Kwame's broker should apply the same input-review policy to brokered calls as to direct ones. When a script hands a document's text to the posting tool, that call gets the review a direct call would get.